**How to test a research project for brittleness**

Phases 6 to 8 of the Parameter Fixation Strategy reference, in the scientific-problem-selection skill of Anthropic's bio-research plugin, check whether a project can survive a setback. They use two labels for project parameters: fixed (must stay) and floating (could change).

1. **Fill in the Parameter Flexibility Matrix (Phase 6).** Give one row each to system, question, tool, application, timeline and resources. Record whether the parameter is currently fixed or floating, which of the two it should be, and whether it could float if a problem arises, answering Yes, No or Maybe.

2. **Compute the flexibility score.** Count the Yes and Maybe answers. The reference judges a project brittle if fewer than 3 parameters can float. Note which parameters provide escape routes.

3. **Plan for each fixed parameter becoming untenable (Phase 7, Scenario Planning).** Write four entries per parameter: why it is fixed, what breaks if it fails, what could float instead as a contingency, and the alternative project that would result from fixing something else.

4. **If you are in a rut, run the Unfixing Exercise (Phase 8).** Describe the project as it stands, then make three attempts. Unfix the system while keeping question and tool. Unfix the tool while keeping system and question. Unfix the question while keeping system and tool.

5. **Evaluate the unfixed versions.** Compare each with the original project. If any of them seems better, the reference's conclusion is that the original was over-constrained.